**Planning chat: scripting CMEK for each new workspace**

*Two engineers discuss automating customer-managed encryption keys (CMEK) on Claude Platform on AWS.*

**Ines:** I want new workspaces on our AWS KMS key without manual steps. How much can be scripted?

**Tobias:** There's an AWS part and a Claude part. The key is created in AWS, and we did ours with the AWS CLI:

```bash
aws kms create-key --region <REGION> --description "Anthropic CMEK" --key-usage ENCRYPT_DECRYPT --policy file://key-policy.json
```

`<REGION>` is the key's region and `key-policy.json` holds the key policy. We took `KeyMetadata.Arn` from the output, since the ARN is what the Claude part needs.

**Ines:** And adding and attaching? I've only done those in the Claude Console, signed in through AWS.

**Tobias:** For a script, use the endpoints listed in the IAM actions reference.

**Ines:** So the script updates the policy first and then creates the workspace?

**Tobias:** That order fails for us, because our policy lists workspaces. A workspace gets its compartment ID and ARN at creation, so there's nothing to list until it exists. Create it without the key.

**Ines:** Then edit the policy.

**Tobias:** Right, and cover every list it has. The compartment ID goes in the `StringEquals` entry. The workspace ARN goes in each `aws:SourceArn` array. The ARN ends in the workspace ID, which starts with `wrkspc_`, so don't put the compartment ID there.

**Ines:** Attach comes last.

**Tobias:** Yes, and attaching can't be undone, so I'd have the script print the workspace and the key ARN and wait for a person to approve.